Over 14 million USPTO filings, together with Trademark Trial and Appeal Board (TTAB) proceedings and Board opinions, make up the U.S. trademark record that one marketplace plugin opens to Claude. That plugin is GleanMark. Both the figure and the description of the access as live come from GleanMark's own listing in the Claude marketplace.